Reviewers need two things from the Spend Limits API for Claude Enterprise: the undecided requests for a higher limit, and each requester's current effective limit and spend so far this period. Listing increase requests with `status=["pending"]` in the Python SDK normally supplies both, since the figures arrive in each request's live `spend_summary`. Code should handle a `null` summary, which appears if it could not be computed. The Enterprise Admin API key needs `read:spend_limits`.

```python
import anthropic

client = anthropic.Anthropic()

queue = client.beta.organization.spend_limits.increase_requests.list(
    status=["pending"], limit=50
)

for increase_request in queue:
    print(f"{increase_request.id}: {increase_request.status}")
```